**Default `sandbox.filesystem` access**

When `sandbox.filesystem` is unset, Claude Code's sandboxed commands can read most of the filesystem. That includes credential files, apart from those hidden by default. Writes are allowed to paths such as the working directory, the per-user temp directory, and `/tmp/claude`. Directories added with `--add-dir`, `/add-dir`, or `permissions.additionalDirectories` are writable as well. The path arrays inside `sandbox.filesystem` widen or narrow this access.